Malik maintains a status dashboard at a game studio and wants a small panel showing which organization the studio's Anthropic key is connected to. He needs to define a data structure for the reply before writing the parsing code, and he does not know how many fields to plan for.

Three fields cover it. The Claude API's Get Current Organization endpoint, `GET /v1/organizations/me`, returns an object called `OrganizationInfo`, made up of `type`, `id` and `name`. The `type` field is the object type and is always `"organization"`. The `id` field is a string in UUID format that identifies the organization. The `name` field is a string with the organization's name.

```json
{
  "id": "12345678-1234-5678-1234-567812345678",
  "name": "Organization Name",
  "type": "organization"
}
```

Malik models those three properties and shows `name` on the panel.